prettier and eslint are the two tools that the anthropic-sdk-typescript repository, home of the Anthropic SDK for TypeScript, uses to format its code. Contributors have two pnpm commands for this work. The first one lints, and the second one formats the code and fixes all lint issues automatically:

```sh
$ pnpm lint
$ pnpm fix
```